A language-tutoring app shows Claude's replies as they arrive, posts raw bytes through the client in one utility, and branches on whether a returned object is a stream. All three spots break when the app moves from the `anthropic` Python SDK 0.x to 1.x.

Each has its own edit. The app got incremental output by passing a stream flag to the parse helper, `parse(stream=)`, and in 1.x that is replaced by `messages.stream()`. The utility passed bytes as `body=`, and bytes now go in `content=`:

```python
# 0.x
body=payload_bytes
# 1.x
content=payload_bytes
```

The branching code used `isinstance` checks against `Stream`, and these must be retargeted for 1.x, so the developer revisits every such check. Running the project's type checker and its test suite afterwards helps reveal call sites that the search overlooked.